Lowercase letters, digits and hyphens make up the whole alphabet available for labelling Workload Identity Federation resources on Claude Platform. A label needs at least one character and can run to 255, so an empty string and a 256-character string are both invalid. The same constraint covers three resource types: issuers, rules and service accounts. It applies to the `name` field of each, and Anthropic writes it as the pattern `^[a-z0-9-]+$`.